Owners of a desktop 3D printer rarely fill in the support form's dropdowns. They paste slicer settings, describe a clicking noise, mention a filament brand and ask about a late spare part, all in one block of text. The manufacturer's developer has spent weeks hand-building signals such as word counts and part-number patterns so that a classifier can cope.

That hand-building is feature engineering, which traditional ML models need extensively, and they often struggle with unstructured data. Complex, unstructured text is an indicator for using Claude. Its language understanding lets it classify accurately from content and context, with no reliance on strict ontological structures, meaning rigid schemes that the input has to fit.

The developer can send the owner's free-form message to Claude through the Claude API, together with a classification prompt, and have it categorized according to what the message says.